**Text and prop value limits in a mod's UI tree**

A UI tree, the structure of elements that a Claude Code mod's `ui.render` hook returns, has its text drawn only up to the first 100,000 characters. On Claude Code v2.1.326 or later, the tree is also measured together with its prop values. Claude Code refuses anything `nested more than 100 lists and objects deep` or with `more than 1000000 values once written out`.